Support for mid-conversation system messages in the Claude API depends on the model named in the request. These messages are `{"role": "system", ...}` entries placed inside `messages` to carry operator instructions. A supporting model takes them through the regular `client.messages.create` call of the Anthropic Python SDK, and the request needs no beta header. An unsupported model refuses the request: the status is HTTP 400 and the error reads `role 'system' is not supported on this model`. The `model` value therefore has to be one that accepts the feature.